A programmer at a language school is moving a class page from an embedded Zoom panel to the full-page Zoom interface, and he wonders whether the join options can be copied across unchanged. They cannot. In the Zoom Meeting SDK for Web, Component View (the embedded panel) passes the meeting password as `password`, while Client View (the full page) spells it `passWord`, with a capital W. The Zoom plugin's web reference in Anthropic's knowledge-work-plugins repository shows Client View's call:

```javascript
ZoomMtg.join({
  meetingNumber: '123456789',
  userName: 'User Name',
  signature: signature, // From auth endpoint
  userEmail: 'user@example.com',
  passWord: 'meeting-password',
  success: (res) => {
    console.log('Joined meeting');
  },
  error: (err) => console.error('Join error:', err)
});
```

Besides `passWord`, the call takes `meetingNumber`, `userName`, `userEmail`, a `signature` obtained from the auth endpoint, and `success` and `error` callbacks.